`resources/directory/read` may omit a file that still appears in the manifest a host holds, meaning the `resources` list in the skill's entry. SEP-2640, the Model Context Protocol (MCP) Skills Extension (Final, created 2026-04-23), reads this as a file the server no longer serves. An attempt to read it will fail. The host recovers by calling `skills/get` with the skill's `SKILL.md` URI to obtain a refreshed entry.